**Reading a failed sandbox chart upgrade**

Look at what Helm reported when the sandbox chart won't upgrade while a self-hosted Claude Managed Agents environment on GKE is being switched to Agent Sandbox `v1beta1`. If nothing went wrong apart from a conflict on `.spec.replicas`, start the switch over from the warm-pool deletion and carry it through to the deployment restart. Adjust the names below to the environment, and don't continue until the upgrade passes. The one difference on this second attempt is the `--force-conflicts` flag:

```bash
kubectl -n cma delete sandboxwarmpools --all
helm upgrade cma kubernetes/chart --namespace cma -f cma-values.yaml --wait --force-conflicts
kubectl -n cma rollout restart deployment
```